Processing Protected Health Information (PHI) through Claude in accordance with HIPAA becomes possible for an organization's workforce after a particular configuration has been enabled. That configuration is offered together with a business associate agreement (BAA) from Anthropic. It is the HIPAA-ready configuration of Claude Enterprise, the product through which organizations deploy Claude to their employees.